**Working in a WSL session in Claude Desktop on a pull request my teammate opened. Can I set it to merge automatically from the app?**

Not from the app. In WSL sessions, and in SSH sessions too, the Code tab's **Merge when ready** option can be switched on for pull requests that are on github.com and name your account as the author. Your teammate is the author here, so go to GitHub and turn on auto-merge for that pull request there. The same applies to any other PR that doesn't meet both conditions.

**Merge when ready** itself just enables GitHub's auto-merge for a PR. For your own pull requests, it also needs the repository to allow auto-merge, or it won't turn on.